**`/mcp reconnect all`**

`/mcp reconnect all` is a Claude Code command added in version 2.1.284 for the interactive terminal. It retries MCP (Model Context Protocol) servers at once. Two kinds of server are covered: every one that failed to connect, and every one that needs authentication. The command is typed as follows:

```
/mcp reconnect all
```